A backend developer labels her Claude Code sessions with a charge code using `/tags`, the command for tagging sessions in Claude Enterprise organizations. One morning her tags are gone, and a teammate can't find the command at all.

In the terminal, a conversation's tags come back when she resumes it on the same computer, with Claude Code 2.1.346 or later. On earlier versions, or in a new conversation, she runs `/tags` again. In VS Code, she runs it again after reloading the window.

Her teammate needs Claude Code 2.1.345 or later. If `/tags` isn't available, he restarts Claude Code, or in VS Code runs Developer: Reload Window. He should also check telemetry: `/tags` and `/project`, the command that sets a project for spend attribution, need feature-flag fetching, so neither appears when telemetry is turned off.